**I assumed Orange stayed on Claude 3 Opus since its translators recommended it. Is that right?**

No. Although Orange's translators strongly recommended Claude 3 Opus during the manga startup's model evaluation, Orange migrated to Claude 3.5 Sonnet, and Anthropic's case study says the move brought significant improvements. Rei Kuroda, Orange's VP of Studio Localization/Head of International Business, said of it: "It's now faster and cheaper, provides more concise expressions, closer to the style of manga." Claude 3.5 Sonnet can also process images directly, and that capability let Orange drop intermediate processing steps from its workflow.